**The `image_documents` parameter of `AnthropicMultiModal.complete`**

`image_documents` is the parameter through which LlamaIndex's `AnthropicMultiModal.complete` receives images for Claude. In the Claude Cookbook notebook "Multi-modal" (March 2024, Python), it takes documents from either of two loaders: `SimpleDirectoryReader` for local files and `load_image_urls` for web addresses. The call to `complete` keeps the same shape in both cases, and only the loading step changes.

```python
image_documents = SimpleDirectoryReader(input_files=["prometheus_paper_card.png"]).load_data()
image_url_documents = load_image_urls(image_urls)

prompt = "Describe the images as an alternative text"
anthropic_mm_llm.complete(prompt=prompt, image_documents=image_documents)
anthropic_mm_llm.complete(prompt=prompt, image_documents=image_url_documents)
```